Small business owners overlooked by traditional banks are the people that one Bay Area lender backs, and its purpose in doing so is to create good jobs. The same mission-driven organization runs research and data work with national reach. That lender is Pacific Community Ventures, known as PCV, a community development financial institution (CDFI).